**How to Roll Out a New Skill with `build-agent`**

The `build-agent` skill in Anthropic's Small Business plugin has seven steps. The first four produce a draft: watch or hear the task, separate what varies from what stays fixed, find the approval gates, and write the skill. The last three, described here as the skill instructs Claude to carry them out, take the draft into use.

**Step 5: Test it on a real case.** Pick a case whose answer the owner already knows, ideally the very one they walked through. Run the new skill and place its output next to the result they got by hand. A mismatch means fixing the skill and running it again; the owner is not asked to accept a near-miss. According to `build-agent`, an owner who has seen a known-good result reproduced will schedule the skill, and one who has not will run it manually and check it every time, saving nothing.

**Step 6: Register it and set the cadence.** Add the skill to `smb-router` so that plain-English requests reach it, and record the trigger phrases the owner actually uses. If the task is a recurring one, offer to schedule it.

**Step 7: Share it, with approval.** Offer to share the skill with the team, and explain three things: who gets it, what data it can reach, and what it can do unattended. Be specific about the risk whenever the skill sends, spends or writes. For a shared skill that sends anything, recommend draft-only, since a skill emailing customers on behalf of someone who neither built it nor knows its assumptions is a real hazard.